**Which Claude Code flag relates to "This session was started with" a sign-in?**

*I got a message that begins "This session was started with", names a sign-in, and then says something about sending the history. I can't tell which setting or option this is about. Where do I look?*

Look at the `--allow-account-switch` flag. The message in Claude Code begins like this, with `<sign-in>` replaced by the sign-in that the session was started with:

```
This session was started with <sign-in>, and this run would send its history using
```

The text compares the sign-in that started the session with what the current run would use to send the session's history. The `--allow-account-switch` flag is the Claude Code option that covers this message, so read its description before you run the session again.